**Q: I've written initiation reports for years. Am I correct that the initiating-coverage skill in anthropics/financial-services wants full three-statement tables rather than summaries, with ten years on the income statement?**

A: Correct. The skill's quality checklist requires a full income statement of 40-50 rows in the DOCX report, with 5 years historical plus 5 years projected. It also requires a full cash flow statement of 30-40 rows and a full balance sheet of 35-45 rows. Revenue then gets three tables of its own: revenue by product at 20-30 rows, revenue by geography at 15-20 rows, and revenue by channel at 10-15 rows. Claude is told to verify these items before delivering the report.